Letting the IAM roles use a new key is not enough when you change the encryption key of a customer-owned Amazon S3 bucket under Enterprise Frontier Safeguards (beta). Amazon S3 also needs a permission in the key's policy so that S3 Inventory can deliver reports each day. The setup file's key policy shows how this is done, and a new key used with roles you created yourself must do the same: allow Amazon S3 to call `kms:GenerateDataKey`.